Default expiry in an Amazon S3 Case bucket for Enterprise Frontier Safeguards (beta) depends on the prefix. Safety Case files in `review-cases/` (Anthropic's requests to investigate messages), Safety Notice files in `review-notices/` and your response files in `review-responses/` all expire after 2,555 days, about 7 years. Transcripts, the copies of messages in `transcripts/flagged/`, expire after up to 30 days. Copy a Transcript to other storage if you need it for longer than that.